**Q: So `04_protocol_operations.md` is the finished, complete protocol once the clinical trial protocol skill writes it?**

It isn't. The instructions for creating that file, in Step 4 of Anthropic's clinical trial protocol skill (life-sciences GitHub repository), say it holds Sections 8-11 only. Claude generates Section 8, then Section 9 using the sample size calculation results, then Section 10, then Section 11. It writes those four to the new file `waypoints/04_protocol_operations.md` and confirms that the file was created successfully.

Earlier parts live elsewhere: Sections 1-5 are in `waypoints/02_protocol_foundation.md` and Sections 6-7 are in `waypoints/03_protocol_intervention.md`. A note attached to the file-creation procedure leaves the final concatenation of all sections to Step 5.